Hand-assembled HTTP requests are scattered through a dental-lab order tracker written in C#. The developer built them to reach the Claude API, assuming that ready-made libraries existed only for scripting languages. Meanwhile, a colleague maintains a TypeScript dashboard, and an analyst writes reports in Python.

All three can use a Claude Platform client SDK, a library for calling the Claude API from a given language. Python, TypeScript and C# each have one, and the Client SDKs reference documentation covers these languages and other client libraries. Java, PHP, Ruby and Rust have Anthropic SDKs as well. In a Ruby project, for example, installation looks like this:

```bash
bundle init
bundle add anthropic
```

Credentials need no hand-written handling either. The SDK reads the `ANTHROPIC_API_KEY` environment variable automatically. If that variable isn't set and the developer has signed in with `ant auth login`, the SDK uses the sign-in.